How can a minutes-long build command run in the background when an agent on `claude-opus-5-6` normally executes commands with the bash tool? Move the command into a custom tool that the request defines, then answer its calls with `status: "running"` and send the outcome when the build ends. The move is necessary because bash is an Anthropic-schema client tool, a group that also includes the text editor, memory and computer use tools. Async tools on the Claude Messages API don't accept calls to anything in that group.